To view and annotate PDFs, the PDF Viewer plugin from Anthropic's knowledge-work-plugins repository depends on one MCP server that is auto-installed and launched through `npx`. Communication with it happens over local stdio, that is, standard input and output on the user's machine. The name of that server is `@modelcontextprotocol/server-pdf`.